**Q: Zoom Video SDK for Web: WebRTC is the default rendering mode, yes?**

No, the default is WebAssembly mode. The Video SDK Web reference in the partner-built Zoom plugin lists four rendering options for the Zoom Video SDK for Web:

- WebRTC mode, which does direct streaming
- WebAssembly mode, the default
- Canvas rendering
- Video element rendering

WebRTC mode is enabled through an option passed when the client is initialized:

```javascript
await client.init('en-US', 'Global', {
  patchJsMedia: true,
  webrtc: true  // Enable WebRTC mode
});
```

The reference credits WebRTC mode with two benefits: up to 1080p HD video and improved performance for direct streaming.